**Q: I've always tuned reasoning with `budget_tokens`. What's the equivalent on Claude Mythos 5, and is thinking off until I enable it?**

`budget_tokens` belongs to extended thinking, the manual mode on earlier Claude models. Claude Mythos 5 uses adaptive thinking, and it is always on, so there is nothing to enable. Adaptive thinking means that the model itself decides how much to think, and you steer that decision through the effort parameter. On the Claude API, effort for Claude Mythos 5 defaults to `high`, which is what applies when a request sets no value. For comparison, Claude Opus 5.6 and Claude Sonnet 5.6 also have always-on adaptive thinking but default to `medium`.